**Will Managed Agents on Bedrock show up on our Anthropic invoice?**

*Finance is asking. I assumed that Anthropic hosts and charges for Claude Managed Agents wherever you reach it from.*

Not on Amazon Bedrock. Claude Managed Agents launched there in beta on December 1, 2026, with AWS as the operator, and AWS billed the usage. Tell finance to expect the charge from AWS. Access followed the same pattern: AWS IAM (Identity and Access Management) controlled who could use it, so permissions for the Bedrock offering are something you handle in IAM. These points describe Claude Managed Agents on Amazon Bedrock specifically, as it stood at its beta launch.